A regional weather service runs jobs on a Kubernetes cluster that ask Claude to write plain-language storm bulletins. The jobs authenticate with a secret that one engineer created, and she is moving to another team next month.

Workload Identity Federation (WIF) is the Claude API method for code in CI, or on a server or cluster that has an identity provider. An identity provider is a service that gives a workload a signed token saying what it is, and Kubernetes does this, as do GitHub Actions, AWS, and Google Cloud.

Under WIF, the bulletin jobs act as a service account, a named identity in the organization that isn't a person. Access is scoped to one workspace and uses short-lived tokens. An organization admin sets WIF up in the Claude Console. If a host gives the code no such signed token, a Developer API key is the choice instead.